**Q: How do I stop Claude Cowork from making up table and metric names in its SQL?**

Give it your real data model through a working folder. Drag your schema export or dbt models, your metrics library and your data dictionary into one folder, then point Cowork at it. For example:

```
Analytics / EMEA-margin-question
  finance-schema.sql
  metrics-library.md
  data-dictionary.xlsx
```

Claude Cowork reads the model from those files, so the SQL is written against your tables and your metric names instead of invented ones. The folder also receives the output: Cowork writes the SQL, the result table and the answer memo back into it.